**Q: I wrote my first Claude Code mod and nothing happens. There's no crash and no error popup, and the session carries on normally. Wouldn't Claude Code stop if my code were broken?**

No, it keeps going. When a mod's module fails, or one of its hooks does, Claude Code skips the failed piece and lets the session continue. A broken mod can therefore look exactly like a mod that loaded and simply had nothing to do. A healthy-looking session tells you little about whether your code works.

Start with two checks. First, see what Claude Code read from the mod's files by running `claude plugin validate` on its directory. Second, find the line Claude Code writes naming your mod when it skips something, then match that message to its cause.